A platform administrator turns on the sandbox's auto-allow mode in Claude Code so his team sees fewer confirmations. He expects that a delete wrapped in a one-line shell script, like the one below, could never be approved silently.

```bash
bash -c 'rm -rf ~'
```

That construct is an inline script: a script passed with `-c` to `sh`, `bash`, `zsh` or a similar POSIX shell. Claude Code looks inside inline scripts for `rm` and `rmdir` commands aimed at critical paths, the protected directories such as the root, home and working directories.

His expectation has an exception. Outside plan mode, and outside auto mode from v2.1.345, the sandbox's auto-allow mode can approve some removals that the check recognizes inside inline scripts, with no prompt. Recognition alone doesn't guarantee that someone gets asked. A deny rule that matches the command blocks it, though an installed mod can still approve some of those calls.